**Q: We run Claude Platform on AWS. Do I delete a telemetry destination the same way, with an Anthropic API key as a bearer token?**

On Claude Platform on AWS, you sign the request with AWS SigV4 (AWS's request-signing scheme) and send it to the regional `aws-external-anthropic` host. The call to the beta Delete a Telemetry Destination endpoint is:

```bash
curl https://aws-external-anthropic.$AWS_REGION.api.aws/v1/organizations/telemetry_destinations/$DESTINATION_ID \
    -X DELETE \
    -H 'anthropic-version: 2026-10-21' \
    --aws-sigv4 "aws:amz:$AWS_REGION:aws-external-anthropic" \
    --user "$AWS_ACCESS_KEY_ID:$AWS_SECRET_ACCESS_KEY" \
    -H "x-amz-security-token: $AWS_SESSION_TOKEN" \
    -H "anthropic-workspace-id: $ANTHROPIC_AWS_WORKSPACE_ID"
```

The access key ID and secret go in `--user`, the session token goes in `x-amz-security-token`, and the workspace ID goes in `anthropic-workspace-id`. `DESTINATION_ID` is the `tdst_...` ID. The deletion can't be undone.